# Reviewer's Reference: What Three Triage Modes Should Deliver

An attorney reviewing work from the `infringement-triage` skill (ip-legal plugin, `anthropics/claude-for-legal`) can check it against what the skill tells Claude to produce. "Enforcement posture" below means the stance, aggressive, measured or conservative, recorded in the practice profile that the plugin's cold-start interview writes.

**Trademark mode.** Expect three parts. A factors table indicates which way each factor cuts. A conclusion line states that the result is "not a finding". The output ends with a routing suggestion set against the enforcement posture.

**Copyright mode.** Expect flagged factors and a fair-use balance carrying the words "the triage does not conclude". Threshold notes should cover ownership, registration and safe harbor, and routing again follows the posture. On ownership, confirm that the triage asked whether the claimant is the owner or an exclusive licensee with standing, and that it flagged any work-for-hire issue, joint authorship, assignment or termination right.

**Patent mode.** The detailed framework lives in the plugin's freedom-to-operate (FTO) skill, and patent mode routes there:

```
/ip-legal:fto-triage
```

The two skills are mirror images. Claim charts, the doctrine-of-equivalents flag and the all-elements rule are shared. The difference is the object: the FTO skill examines one's own product, while infringement triage examines an accused product. Design patents, marked by a `D` prefix, are an exception and get no claim chart.

In every mode the skill never concludes. Where a point is uncertain, Claude is told to flag it and leave the decision to the attorney.